An interactive-fiction studio sends direct requests to Claude Fable 5.1 on Amazon Bedrock. It wants brief replies for minor characters and fuller ones for major plot scenes, and it is also eyeing an upgrade to Claude Fable 5.2.

The effort parameter handles the first goal: `output_config.effort` on a Messages API request controls how many tokens go into the response. Claude Fable 5.1 and Claude Fable 5 are listed for effort on every cloud platform and API apart from Microsoft Foundry (hosted on Azure), so the studio's present setup qualifies.

The upgrade needs a closer look. Claude Fable 5.2 is missing from Microsoft Foundry (hosted on Azure) too, and it has a second gap: the Amazon Bedrock Messages API list. It does appear for effort under Amazon Bedrock Managed Agents, Amazon Bedrock (bedrock-runtime) and Claude Platform on AWS, which gives the studio other routes on AWS.